**Q: I'm putting together a plan for our Claude API app and want to promise an 11% cut in output tokens with no quality loss. Safe to commit to?**

Don't commit to it yet. The figure comes from one customer, who self-reported output-token cuts of about 11% with quality flat or improved. It is a practitioner report, not a benchmark measurement, so it shows that such a result has been reported once and gives no guarantee for your app. Cite it with that label if you mention it. For a number you can promise, run your output-reducing prompt on your own eval and record output tokens, quality and median reply length. The effort is most worthwhile in latency-bound products, where streamed tokens are latency that users perceive directly.